**From joining to leaving a Zoom Video SDK for Web session**

Event listeners are registered before the user's own media starts in the partner-built Zoom plugin's complete Zoom Video SDK for Web example, found in Anthropic's knowledge-work-plugins repository. Only `client.join()` and fetching the media stream come ahead of them. Once video and audio are on, the user's own video is rendered first and participants already present are rendered next. All of this lives in `joinSession()`, and departure is a single `await client.leave()` inside `leaveSession()`.

```javascript
async function leaveSession() {
  await client.leave();
  console.log('Left session');
}
```